**How to authenticate to Claude in Microsoft Foundry with Entra ID in Python**

Microsoft Entra ID authentication puts access to Claude in Microsoft Foundry under Azure role-based access control (RBAC) and ties it to your organization's identity management. Setup takes three steps:

1. Enable Entra ID authentication on your Foundry resource.
2. Obtain an access token from Entra ID.
3. Send that token in the `Authorization: Bearer {TOKEN}` header.

With Anthropic's Python SDK, you hand the `AnthropicFoundry` client a token provider built with `azure.identity`:

```python
from anthropic import AnthropicFoundry
from azure.identity import DefaultAzureCredential, get_bearer_token_provider

token_provider = get_bearer_token_provider(
    DefaultAzureCredential(), "https://ai.azure.com/.default"
)

client = AnthropicFoundry(
    resource="example-resource",  # your resource name
    azure_ad_token_provider=token_provider,
)

message = client.messages.create(
    model="claude-opus-5-6",
    max_tokens=1024,
    messages=[{"role": "user", "content": "Hello!"}],
)
print(message.content)
```

Replace `example-resource` with your own resource name. The `model` value deserves a second look: it names a deployment, meaning the model instance you created inside the resource. A deployment is named after its model ID by default, so `claude-opus-5-6` works for a Claude Opus 5.6 deployment that kept the default. If you chose a custom name in the Foundry portal, pass that name instead.

What comes back follows the standard Claude API response format, `usage` object included. Foundry also puts request identifiers in the HTTP response headers. Should you need support, give them two values, `request-id` and `apim-request-id` (from Azure API Management), so the call can be found in both Anthropic's and Azure's systems.